**If I set `name: fancy` on a skill in my Claude Code plugin, does that get rid of the `my-plugin:` part?**

The prefix stays. Skills in a plugin's `skills/` subdirectory are namespaced by the plugin, and the frontmatter `name` replaces the directory name only in the last segment of the command:

```
my-plugin/skills/review/SKILL.md                    →  /my-plugin:review
my-plugin/skills/review/SKILL.md with name: fancy   →  /my-plugin:fancy
```

There is still a short form. The bare `/fancy` also invokes the skill, unless another command already uses that name. When the name is taken, type the full `/my-plugin:fancy`.